**Q: I've wired plenty of SDKs into React. My assumption is that the Zoom plugin's chat component unregisters every listener it registers in its effect cleanup. Correct?**

Correct. In the React `Chat` example for the Zoom Video SDK for Web (partner-built Zoom plugin, anthropics/knowledge-work-plugins), one `useEffect` with dependencies `[client, chatClient]` first loads history, receivers and privilege. It then subscribes to four events with `client.on`, and its cleanup function removes the same four handlers with `client.off`.

```typescript
useEffect(() => {
  setMessages(chatClient.getHistory());
  setReceivers(chatClient.getReceivers());
  setPrivilege(chatClient.getPrivilege());

  const handleMessage = (payload: ChatMessage) => {
    setMessages(prev => [...prev, payload]);
  };
  const handlePrivilege = (payload: { chatPrivilege: ChatPrivilege }) => {
    setPrivilege(payload.chatPrivilege);
  };
  const handleUserChange = () => {
    setReceivers(chatClient.getReceivers());
  };

  client.on('chat-on-message', handleMessage);
  client.on('chat-privilege-change', handlePrivilege);
  client.on('user-added', handleUserChange);
  client.on('user-removed', handleUserChange);

  return () => {
    client.off('chat-on-message', handleMessage);
    client.off('chat-privilege-change', handlePrivilege);
    client.off('user-added', handleUserChange);
    client.off('user-removed', handleUserChange);
  };
}, [client, chatClient]);
```